Along the left edge of a chart, the number `6.838607594936709` crowds the axis. The chart belongs to the eval report for a fitness-coaching app built on Claude, and the developer plans to show it at tomorrow's team review. She wonders whether her scores are corrupt.

What she sees is a display problem with a known meaning. On the Summary chart of the claude-api skill's full eval report viewer, which `build-report.mjs` generates, the y-axis ticks should be short, readable numbers. A tick like `6.838607594936709` means a formatter is missing.

This is one of the checks to make by opening `report.html` before handing it over. Report problems of this kind are fixed in `_state.json` or the runner's `grade` output, and the report is then rebuilt from `.claude/hillclimb/<flow>/`. The check concerns the full viewer and isn't among the checks for the lite report.